The `output-300k-2026-03-24` header is a beta option that applies to the Message Batches API, where it raises output to as much as 300k tokens. It works with nine models:

* **Opus:** Claude Opus 5.5, Claude Opus 5, Claude Opus 4.8, Claude Opus 4.7, and Claude Opus 4.6.
* **Sonnet:** Claude Sonnet 5.5, Claude Sonnet 5, and Claude Sonnet 4.6.
* **Haiku:** Claude Haiku 5.5.

Claude Sonnet 5.6 is absent from the supported models.